Shipping an edited Agent Skill folder and then locking a Claude Messages API request to it takes two calls in Python. The first uploads the whole directory as a new version of the custom Skill, and the second passes the returned ID as `version`. Swapping that ID for `"latest"` makes the request follow the newest upload. The SDK method behind the first step is `client.skills.versions.create`, with `files_from_dir` from `anthropic.lib`.

```python
from anthropic.lib import files_from_dir

client = anthropic.Anthropic()

new_version = client.skills.versions.create(
    skill_id="skill_01AbCdEfGhIjKlMnOpQrStUv",
    files=files_from_dir("financial_skill"),
)

response = client.messages.create(
    model="claude-opus-5-6",
    max_tokens=4096,
    container={
        "skills": [
            {
                "type": "custom",
                "skill_id": "skill_01AbCdEfGhIjKlMnOpQrStUv",
                "version": new_version.id,
            }
        ]
    },
    messages=[{"role": "user", "content": "Use updated Skill"}],
    tools=[{"type": "code_execution_20250825", "name": "code_execution"}],
)
```